A support team lead complains to her IT administrator that agents approve the same ticketing tool in Claude Desktop again and again, and she asks whether an approval can be made to last. The ticketing tool is connected over MCP (Model Context Protocol), the open standard for connecting tools to Claude.

The setting for this is Claude Desktop's managed configuration key `mcpPersistentAlwaysAllowEnabled`, labeled "Allow persistent tool approvals". It is a boolean and first shipped in v1.24012.9 (2026-07-24), so the administrator should confirm the agents' machines run at least that release.

With device management (plist or registry), the administrator sets `mcpPersistentAlwaysAllowEnabled` to `true`. In a local configuration file or bootstrap remote configuration, the name drops its prefix and moves under `mcp`:

```json
{
  "mcp": {
    "persistentAlwaysAllowEnabled": true
  }
}
```